**Q: Which Claude models work with Managed Agents vaults? I'd guessed only the newest ones.**

Vaults, which store end users' third-party credentials for Claude Managed Agents sessions, support twenty models, including several from the 4.x line. The feature is in beta under the header `managed-agents-2026-04-01`.

- Fable: claude-fable-5-2, claude-fable-5-1, claude-fable-5
- Mythos: claude-mythos-5-2, claude-mythos-5-1, claude-mythos-5, claude-mythos-preview
- Opus: claude-opus-5-6, claude-opus-5-5, claude-opus-5, claude-opus-4-8, claude-opus-4-7, claude-opus-4-6, claude-opus-4-5-20251101
- Sonnet: claude-sonnet-5-6, claude-sonnet-5-5, claude-sonnet-5, claude-sonnet-4-6
- Haiku: claude-haiku-5-5, claude-haiku-4-5-20251001

Two of those IDs carry a date suffix, claude-opus-4-5-20251101 and claude-haiku-4-5-20251001, and the other eighteen do not. An agent built on claude-sonnet-4-6 or claude-opus-4-6, for example, can use vaults without moving to a later model.